Pasting contracts by hand is the fallback when Box is not connected to the Commercial Counsel plugin; once Box is connected, the plugin pulls documents automatically. A Claude Code user connects it through `/mcp` or by adding the Box MCP to the config, and a Claude Cowork user goes to Settings → Connectors → Add → Box and signs in. These steps are the sample wording that the `cold-start-interview` skill of `commercial-legal`, in Anthropic's GitHub repository anthropics/claude-for-legal, gives Claude for a broader instruction: whenever a connector shows as not connected, tell the user how to connect it.